**The frame around the content: opening and closing events of a Claude stream**

A streamed response from the Claude Messages API has a frame and a filling. The frame consists of message-level events, and the filling is a numbered series of content blocks. Anthropic's example, in which `claude-opus-5-6` uses web search to answer a question about New York weather, shows both.

The frame opens with `message_start`. Its message object is a shell: `"role":"assistant"` and the `model` are set, `content` is an empty array, and both `stop_reason` and `stop_sequence` are `null`. A `usage` object is already present and reports 2679 input tokens and 3 output tokens.

The filling follows, all within the same request. Index 0 is Claude's opening text, index 1 is the search call, index 2 holds the results, and the answer text begins at index 3. Text blocks on either side of the search behave alike. Each begins with a `content_block_start` carrying `{"type":"text","text":""}`, and `text_delta` deltas with the same `index` supply the words. A `ping` event belongs to no block, has no `index`, and may appear among those deltas. The final `content_block_stop` in the example has index 17.

Two events close the frame. `message_delta` supplies the `stop_reason`, here `"end_turn"`, together with the closing usage:

```json
{"input_tokens":10682,"cache_creation_input_tokens":0,"cache_read_input_tokens":0,"output_tokens":510,"server_tool_use":{"web_search_requests":1}}
```

Both token counts are higher than the opening ones: 10682 against 2679 for input, and 510 against 3 for output. The `web_search_requests` field counts searches, and one was made. `message_stop` then ends the stream.

These events are server-sent events. Amazon Bedrock's `bedrock-runtime` endpoint supports streaming but does not send plain server-sent events.